Cloud deployment, integrations and SingleStore fundamentals each have a skill of their own: `singlestore-cloud-deploy`, `singlestore-integrations` and `singlestore-knowledge`. Four further jobs are handled by slash commands: connecting with `/singlestore-setup`, querying with `/singlestore-query`, summarizing a schema with `/singlestore-explore`, and local Docker guidance with `/singlestore-local`. Together, these three skills and four commands come with the official SingleStore plugin for Claude Code.